To find which Zoom documentation stands behind the Rivet guidance in the Zoom plugin for Claude, look at two crawls. The first covers the Rivet JavaScript pages of developers.zoom.us, saved as `get-started.md`, `authorization.md`, `apis-events.md`, `config-options.md`, `deployment.md` and `event-shortcuts.md`, along with the top-level `javascript.md`. The second is the TypeDoc crawl of zoom.github.io/rivet-javascript. The file that names them is the Rivet Source Map of the rivet-sdk skill, part of the partner-built Zoom plugin in Anthropic's knowledge-work-plugins GitHub repository.